**Autocomplete doesn't know the event name**

A Python developer at a 3D-printing service wants to hold a print job until the agent's model files are stored on the self-hosted Claude Managed Agents server. His editor offers no type for the event that signals this.

The SDK has no type for `session.files_synced`, a preview event sent when the server finishes copying a turn's outputs. The name is passed as a string. The loop requests the newest matching event until it is the sync event instead of the last tool result:

```python
client = Anthropic()
session_id = os.environ["SESSION_ID"]
betas = ["managed-agents-2026-04-01", "self-hosted-files-2026-12-09"]
event_types: list = ["user.tool_result", "session.files_synced"]

for _ in range(60):
    events = client.beta.sessions.events.list(
        session_id, types=event_types, order="desc", limit=1, betas=betas
    )
    if events.data and events.data[0].type == "session.files_synced":
        print("Files synced")
        break
    time.sleep(5)
```

Sixty checks, 5 seconds apart, cap the wait at 5 minutes. The cap matters because a turn that changed no outputs sends no event.